The tabular-review skill in the corporate-legal plugin of Anthropic's claude-for-legal repository has three "not found" states, `not_present`, `unclear` and `needs_review`, and keeps them separate deliberately. Its reasoning is that they are three different pieces of information. A deal team, the skill says, handles "the contract is silent on assignment" very differently from "the assignment clause is ambiguous," and collapsing both into one blank cell would lose the distinction.